**Worked Example: Picking Up a Project with Saga**

This example follows an AI assistant that uses Saga — Project Tracker for AI Agents, a Claude marketplace plugin, on a website redesign that runs over two sessions. Saga keeps projects, epics, tasks, subtasks, notes and decisions in a structured SQLite database that carries across sessions, and it takes the place of scattered markdown files.

**First session.** The assistant records two tasks, "Choose layout" and "Build home page". The second cannot start before the first is finished, so the assistant expresses that order as a task dependency. Saga's dependencies come with automatic blocking and unblocking of tasks. While weighing two layouts, the assistant writes its reasoning on the layout task with `comment_add`. Comments in Saga are threaded discussions on tasks, meant to leave a decision trail. A summary of a planning meeting goes into the notes system through `note_save`; that system covers decisions, context, meeting notes and blockers.

**Second session.** The assistant begins with a single call to `tracker_dashboard`. According to Saga's listing, this one call returns a full overview with a natural language summary, and it supplies the project context needed to resume work. For more detail, the assistant reads the layout discussion with `comment_list` and the saved meeting summary with `note_list`.

Suppose several tasks now need changing. Saga's batch operations let the assistant update multiple tasks in one call, and its tools include `task_batch_update`. Batch operations also cover creating multiple subtasks in one call, which suits breaking "Build home page" into smaller pieces.